For idempotency when processing Zoom Phone Smart Embed events, a host page should store `event.id`, with the condition that this applies only when the field is present. Its dispatcher, which routes events by type, should also tolerate event types that are new to it. Both pieces of advice come from the Zoom plugin in anthropics/knowledge-work-plugins, specifically the phone skill's example named Smart Embed postMessage Bridge Pattern.